Hooks in Claude Code are shell commands that you define yourself. Claude Code executes them at specific points in its lifecycle, such as when it edits files, finishes tasks, or needs input. Because Claude Code runs a hook itself, a hook gives you deterministic control: the action always happens at that point, instead of relying on the LLM to choose to run it.